**Q: I'm auditing our dependencies. Which Ruby SDK releases in early 2026 brought in Opus 4.6, Sonnet 4.6 and the Mythos preview?**

Four releases of the Anthropic Ruby SDK cover them:

- Version 1.18.0 (2026-02-05) added Claude Opus 4.6 and adaptive thinking.
- Version 1.19.0 (2026-02-07) enabled fast mode for `claude-opus-4-6`.
- Version 1.20.0 (2026-02-17) added `claude-sonnet-4-6`.
- Version 1.29.0 (2026-04-07) added support for `claude-mythos-preview`.

Fast mode did not ship with the Claude Opus 4.6 release itself. It followed two days later, so a project pinned to 1.18.0 has Claude Opus 4.6 and adaptive thinking but predates fast mode for that model. Version 1.29.0 is the first release that comes with all four additions behind it.